Filing a vulnerability report, publishing a patch, and contacting a project's maintainers are decisions reserved for the user who ran the audit. Claude is told to halt ahead of any publishing or reporting and to hand over the inventory and findings as they stand. This stopping point closes step 8, the final step of the early reachability audit in the attack-surface-analysis skill of the Claude Security plugin for Claude Code.